Answering Service Care, a plugin in the Claude plugin marketplace, lets users see their balance, its listing on claude.com states. The balance comes with a secure link to pay, and payment takes place in the Client Portal. In the listing's words, users can "see your balance with a secure link to pay in the Client Portal." The plugin comes from the company Answering Service Care.